Routing rules for an aquarium-care app's internal proxy list every upstream path that may pass. The developer adding a live feed for a helper agent needs the exact addresses and assumes that both feeds share the same ending.

They do not. Claude Managed Agents (beta) has two stream endpoints with different suffixes:

```text
GET /v1/sessions/{session_id}/events/stream
GET /v1/sessions/{session_id}/threads/{thread_id}/stream
```

The first is the session-level stream. The second is the stream of one session thread, which is where a subagent's events are read in a multiagent session. `/events/stream` exists only at the session level, so `/threads/{thread_id}/events/stream` is not an endpoint and has no place in the rules.

The proxy must also forward the `managed-agents-2026-04-01` beta header. A 404 on a stream URL means a wrong path, a wrong ID, or no managed-agents beta header at all, because the thread endpoints are beta-gated.